**How do I control who can do what on Claude Platform on AWS? I tried writing `bedrock:` actions out of habit.**

Access control on Claude Platform on AWS runs through AWS IAM with ordinary policy syntax, but the namespace differs from Amazon Bedrock's. Use `aws-external-anthropic`, which is both the IAM action namespace and the SigV4 service name. Actions take the form `aws-external-anthropic:<Action>`, and you allow or deny them on specific workspaces. This statement allows inference on all workspaces:

```json
{
  "Effect": "Allow",
  "Action": ["aws-external-anthropic:CreateInference"],
  "Resource": "arn:aws:aws-external-anthropic:*:*:workspace/*"
}
```

The statement isn't a complete policy. Any principal calling the API also needs the AWS STS actions `sts:GetWebIdentityToken` and `sts:TagGetWebIdentityToken`.